Release announcements at a small software company follow wording that the marketing lead maintains as a named prompt on the team's Model Context Protocol (MCP) server. A developer's script holds a pasted copy, which falls behind whenever the original is edited.

With the Anthropic TypeScript SDK, the script can fetch the prompt when it runs and send it straight to Claude. `getPrompt` on a connected MCP client returns the prompt's messages in MCP form. The beta helper `mcpMessages()` converts them to Claude API messages for `anthropic.beta.messages.create()`.

```typescript
import { mcpMessages } from "@anthropic-ai/sdk/helpers/beta/mcp";

const { messages } = await mcpClient.getPrompt({ name: "release-announcement" });
const response = await anthropic.beta.messages.create({
  model: "claude-opus-5-6",
  max_tokens: 1024,
  messages: mcpMessages(messages)
});
console.log(response.content);
```

Here `anthropic` is `new Anthropic()`, and `mcpClient` is a connected `Client` from `@modelcontextprotocol/sdk/client/index.js`. `mcpMessages()` throws `UnsupportedMCPValueError` for a value the Claude API doesn't support, such as a resource link or an unsupported MIME type.